**Start conversational, automate later**

Knowing when to delegate research, parallelize work, or request a fresh perspective gives better results than leaving subagent use to Claude's own initiative, Anthropic says in its Claude Code subagents guide dated April 7, 2026. The suggested path opens with plain requests in conversation or rules in CLAUDE.md. Requests that come up again and again show what deserves automation. The event-triggered option comes later, once workflows have matured: hooks, which the guide ranks as the most automated method.